A column header such as "Revenue ($mm)" tells the reader its units, and Claude is told always to state units in headers when building a discounted cash flow (DCF) model. Per-share amounts take the format `$#,##0.00`, amounts in millions take `$#,##0`, other large figures take `#,##0`, and percentages take `0.0%`. Years are stored as text so that "2024" never appears as "2,024". These formats follow the xlsx skill standards and are set out in the dcf-model skill of Anthropic's financial-services repository.